For blog writing, the `content-creation` skill in Anthropic's marketing plugin recommends an 8th-grade reading level when the audience is broad, adjusted upward for technical audiences. Paragraphs should be short, at 2-4 sentences, with a subheading every 200-300 words and bullet points or numbered lists to break up the text. The skill also asks for active voice, key information front-loaded in each section, and at least one data point, example or quote per section.